Update Compliance Settings, a beta endpoint of the Claude API, can be called with curl at `https://api.anthropic.com/v1/organizations/compliance_settings`. The command below sets `state` to `enabled`, which turns on the Compliance API and begins capturing organization activity events. It passes the API key from `$ANTHROPIC_API_KEY` as a bearer token in the `Authorization` header.

```bash
curl https://api.anthropic.com/v1/organizations/compliance_settings \
    -H 'Content-Type: application/json' \
    -H 'anthropic-version: 2026-10-21' \
    -H "Authorization: Bearer $ANTHROPIC_API_KEY" \
    -d '{
          "state": {
            "type": "enabled"
          }
        }'
```